# Migration Note: Replacing a Hand-Run `ant beta:agents create` with `ant apply`

**Before.** A Claude Managed Agents (beta) agent was created from a shell script using Anthropic's `ant` CLI. Its system prompt sat in a separate text file. The script could not use `--system @path`, because `--system` on `beta:agents` is one of the plain scalar flags that send a path exactly as written, so the field went through stdin:

```sh
ant beta:agents create --name "Summarizer" --model '{id: claude-sonnet-5-6}' <<'YAML'
system: "@./prompts/summarizer.txt"
YAML
```

**After.** The recommended way to define agents, environments, skills, memory stores, vaults and deployments is one file per resource (a directory, for a skill) kept in the repo and synced by `ant apply`. An agent is a Markdown file whose YAML frontmatter is the config and whose body is the system prompt, so the separate prompt file disappears:

```markdown
---
# agents/summarizer.md
name: Summarizer
model: claude-sonnet-5-6
tools:
  - type: agent_toolset_20260401
    default_config: {permission_policy: {type: auto}}
    configs:
      - {name: web_fetch, enabled: false}
      - {name: web_search, enabled: false}
---

You are a helpful assistant that writes concise summaries.
```

**Steps.**

1. Run `ant --version` and upgrade anything below 2.18.0. Older releases can refuse to apply some agents and deployments.
2. From the repo root, run `ant apply agents/summarizer.md`. It shows a plan, then creates or updates whatever differs.
3. Commit the `claude-lock.json` that it writes. That file holds each resource's ID, and later runs use it to update the same agent rather than create a duplicate.